Claude Managed Agents received two additions relevant to automation on June 9, 2026. Scheduled deployments let sessions run on a cron schedule, so the developer had no scheduler of their own to manage. Separately, the `session.thread_*` webhook events started to include a `session_thread_id` field, which identifies the multiagent thread that triggered the event.